`event.evaluated_permission == "ask"` marks a tool-use event that needs confirmation in a Claude Managed Agents (beta) session stream. In the Python SDK, the stream loop confirms each such event once and records its ID in `confirmed`, the set of IDs already confirmed in this session.

```python
if event.evaluated_permission == "ask" and event.id not in confirmed:
    client.beta.sessions.events.send(session.id, events=[{
        "type": "user.tool_confirmation",
        "tool_use_id": event.id,
        "result": "allow" if approve(event) else "deny",
    }])
    confirmed.add(event.id)
```

The developer writes `approve()`. It asks a person or applies a rule, and it denies when unattended.